**Steps inside a traced Messages API request**

With a telemetry destination configured, each step the Claude API performs for a Messages API request becomes an INTERNAL span. Model runs appear as `anthropic.model_request` with `gen_ai.usage.*`, server tools as `anthropic.tool_use <name>` (for example `web_search`), MCP connector tools as `anthropic.mcp_tool_use <name>`, and context compaction, when it happens, as `anthropic.compaction` with separate usage. Their parent is a SERVER span that shares the SDK CLIENT span's name, like `anthropic.messages.create`, and the `traceparent` header attaches it under that client span. To isolate the API's side, filter on `service.name = claude-platform`. Span names are beta and may change.